**Finding out whose audio status changed**

To log which meeting users had an audio status change, the Zoom plugin's Windows Meeting SDK example takes each `IUserAudioStatus` entry and calls `GetUserId()` for the user's ID and `GetStatus()` for an `AudioStatus`. Entries come from an `IList<IUserAudioStatus*>*`, sized with `GetCount()` and indexed with `GetItem(i)`. The example guards against a null list by returning before the loop starts. All of this runs inside the `onUserAudioStatusChange` callback of the audio listener.

```cpp
if (!lstAudioStatusChange) return;
int count = lstAudioStatusChange->GetCount();
for (int i = 0; i < count; i++) {
    IUserAudioStatus* audioStatus = lstAudioStatusChange->GetItem(i);
    unsigned int userId = audioStatus->GetUserId();
    AudioStatus status = audioStatus->GetStatus();
}
```